**Am I stuck matching on the Okta Client ID in Anthropic federation rules? I'd prefer to key on an attribute that we define ourselves.**

You can match on custom claims instead. Workload Identity Federation with Okta normally uses the `sub` claim, which holds the service app's Client ID, but an optional step gives the rule other values to check.

In Okta, open the **Claims** tab of your custom authorization server and add a claim to the access token. On the Anthropic side, refer to that claim in the federation rule in one of two ways: with the `claims` map, or with a `condition` written in Common Expression Language (CEL). If the Client ID already identifies the workload well enough, skip the custom claim.